**Q: `ReferenceError: __dirname is not defined`. It's a `.ts` script that loads a chart image before calling the Claude API. Is the SDK broken?**

No, the Claude API TypeScript SDK is not the cause. Your file runs as an ES module (ESM), and ES modules leave both `__dirname` and `__filename` undefined. A line like this one throws at runtime:

```typescript
// Fails in an ESM .ts file
fs.readFileSync(path.join(__dirname, "chart.png"));
```

Switching to `__filename` won't help, since it is undefined too. Never write `path.join(__dirname, ...)` in an ESM `.ts` file. Use a bare relative path such as `fs.readFileSync("./chart.png")` to read relative to the current working directory, or derive the script's own folder with `path.dirname(fileURLToPath(import.meta.url))`.